Even an achievable delivery date rests on conditions, usually that material arrives and that the shop's current load holds. A report that the date can be met should therefore state those dependencies alongside the confirmation. Claude receives this instruction in the `date-and-load.md` reference of the `quote-build` skill, which belongs to Anthropic's Claude for Manufacturing plugin.